**Can I still stop an agent when its geography is blocked?**

*An admin removed an inference geography from what our workspace allows. A session with async tools uses it. Messages fail with 400. Am I locked out completely?*

No, interrupting the agent still works. What fails in a Claude Managed Agents (beta) session with async tools, when the workspace doesn't allow the session's inference geography, is the `user.message` event, which gets a 400. An answer to a call might get the same error, so don't count on replying to pending calls either.

To clear the error, have the workspace allow that geography again. Until that happens, the interrupt remains available if you need the agent halted.